Amara has written up her architecture studio's method for pricing renovations as a folder of instructions. She wants her hosted agent to use it, and she is unsure which of her curl requests need a beta header.

In Claude Managed Agents, such packaged expertise is a custom skill. She uploads it to her workspace through the Skills API, as a zip or as files:

```
POST /v1/skills
```

The call returns a `skill_*` id, which goes into the agent's `skills[]` array as the `skill_id` with type `custom`.

The headers differ between the two steps. According to the launch-your-agent repository's inventory, refreshed on 2026-09-21, the Skills API is out of beta and `/v1/skills` itself needs no beta header. Attaching skills to an agent is still a Managed Agents beta call, which uses `anthropic-beta: managed-agents-2026-04-01`.